`~/.claude/CLAUDE.md` is where the claude-md-improver skill recommends putting user-wide preferences, which it calls global defaults. The skill, which audits CLAUDE.md context files for Claude Code as part of Anthropic's CLAUDE.md Management plugin, describes this location as holding user-wide defaults across all projects. "Global defaults" is the last of the five tips that the skill has Claude share when presenting its recommendations.